A technical lead has to choose a language model for a product that writes whole applications. He wants to see how another company compared its options and which criteria decided the matter.

Emergent, an AI platform with autonomous coding agents, tested leading proprietary models and open source options. According to Anthropic's case study, which does not name the Claude version, Claude proved substantially better on the dimensions that mattered most to Emergent. There were three. Instructions given once stayed consistent throughout entire projects. Command execution showed high accuracy in tool-calling syntax, meaning the format of requests to outside tools, and in multi-step workflows. Claude also consistently generated full code files of 500+ lines without truncation, that is, without cutting the file short. These results come from Emergent's own testing.